**Q: Since the AI policy in that student course is personal, I assume the exercise only looks at my own habits?**

It goes beyond your own habits. The Foundation Building exercise in Lesson 5 of Claude Academy's AI Fluency for Students, an offline step toward writing your own policy for AI use, also asks you to consider the perspectives of others. It poses four questions:

- How would you want your classmates to use AI?
- What would you think if your professor used AI in different ways?
- How would you want employees to use AI if you were an employer?
- What uses of AI would make you uncomfortable if others did them?

You consider these in addition to your own values and boundaries.